Samuel, an identity administrator, has been asked to send fewer groups at sign-in because oversized headers are causing `431` errors, and he worries about locking people out. Before trimming the identity provider's groups claim for the Claude apps gateway, he lists every group named in these settings and keeps them all:

* `oidc.allowed_groups` decides who can sign in.
* `admin.admin_groups` decides who can call the admin API with their gateway session.
* `match.groups` in `managed.policies` decides which policy applies to a developer.
* `groups` on an upstream decides which upstreams serve a developer.
* `rbac_group` spend caps decide which group caps apply to a developer.
* `attributionProject` in Claude Code settings names the group that each developer's spend is logged under.